The Testing section of the anthropics/claude-quickstarts pull request template asks for two things. It opens with a comment prompting contributors to describe the testing they have done, and it then offers three checkboxes, covering added or updated unit tests, manual testing, and verification in a development environment.

```markdown
## Testing
<!-- Describe the testing you've done -->
- [ ] Added/updated unit tests
- [ ] Tested manually
- [ ] Verified in development environment
```